**Q: Our background job renews ID tokens for Sign in with Claude users. When it hits `invalid_grant`, should it automatically push the person into a fresh login?**

Treat that user as signed out, and send them to sign in again with offline access, the approval that lets your app keep its access and get new ID tokens without another sign-in.

Whether to start that sign-in automatically depends on where you store tokens. If your app keeps tokens on each device, let the user start it, for example with a sign-in button. A new sign-in with offline access ends the user's earlier tokens, so triggering it on a tablet would end the tokens on their phone and desktop too. Afterward, keep only the newest refresh token. Sign in with Claude is a beta service, and this behavior can change during the beta.